On the train home, a wedding planner finishes a day-of timeline that Claude drafted in Claude Docs. She opens it on her phone, wants the florist to see it, and finds no way to change who has access.

Two things explain this. A doc in Claude Docs starts private to the person who created it, so the florist sees nothing until it is shared. Also, sharing settings can't be changed in the Claude app for iOS and Android, even though a doc can be viewed and edited there.

She needs to open the doc outside the mobile app, for example in Claude on web or desktop. A doc is shared the way any artifact is shared: open it and click "Share." Her docs are saved in the Artifacts tab, so she can find the timeline there.